A Claude workspace that doesn't retain data offers no setting for a customer-managed encryption key (CMEK). Anthropic provides that control only for workspaces where data is retained. An administrator who can't find it should begin by choosing **Standard data retention** for the workspace, because that choice comes before the missing control, which is labeled **Encryption key**.